Reading a Plugin's versions in a Claude Enterprise organization requires a key with one of three scopes. Either `read:plugins` or `read:org_audit` works on an Admin API key. The third, `read:compliance_org_data`, goes on a Compliance Access Key and is not accepted unless the Compliance API is enabled. These are the credentials for List Plugin Versions, the Plugins API endpoint at `GET /v1/organizations/plugins/{plugin_id}/versions`, which is closed to organizations with HIPAA readiness enabled and to Claude Platform (Claude Console) organizations.